**Design question: my app creates a Claude Managed Agents session first, then attaches whatever it needs once the user picks options. Does that order work for every resource type?**

Not for memory stores. In Claude Managed Agents (beta), a `memory_store` resource attaches at session-create time only. The endpoint that attaches resources to an existing session, `POST /v1/sessions/{session_id}/resources` (`client.beta.sessions.resources.add` in Python and TypeScript), handles `file` and `github_repository` resources and cannot add a memory store later.

Your app therefore has to know whether a session needs a memory store before it calls `POST /v1/sessions` (`client.beta.sessions.create`). Files and GitHub repositories can follow afterwards through `add`, except in self-hosted environments, which reject those two types and accept only `memory_store`, again at creation.